# Practice exam: reading Inference hooks transcripts

Four multiple-choice items for developers who build an AI security server for Inference hooks, which Claude Enterprise organizations use to allow or deny governed requests.

**1. Two consecutive entries in `messages` have the role `user`. What does this indicate?**
(a) A corrupt frame. (b) Nothing unusual.
*Answer: b.* A turn is omitted entirely when all of its blocks are excluded, so strict alternation isn't guaranteed. Tool results also use the `user` role, matching the public Messages API; the only other role is `assistant`.

**2. Several `tool_result` blocks share one `tool_use_id`. Is that valid?**
(a) Yes. (b) No, IDs are one-to-one.
*Answer: a.* The value points to the `id` of one `tool_use` block. With async tools, an application can reply to the call right away and send the output later, once the conversation has moved on, and each reply is a separate `tool_result`.

**3. Which pattern is more dependable on late async tool output?**
(a) One anchored to the start of a line. (b) One that matches within a line.
*Answer: b.* The API can insert short text for Claude, such as a prefix on every line of late output or a header in a result. Anchored and multi-line rules can miss the output.

**4. Where should a server look for document text?**
(a) `attachment` blocks only. (b) `attachment`, `text` and `tool_result` blocks.
*Answer: b.* Any of the three can hold it. When Claude receives only a file path for an attachment, the transcript has nothing from that file except the text tools return.